# Troubleshooting: log output from the Anthropic TypeScript SDK doesn't match the configuration

**`ANTHROPIC_LOG` is set, but verbosity didn't change.**
Look at the client constructor. The SDK takes its log level from either the `ANTHROPIC_LOG` environment variable or the `logLevel` option, and the option wins when both are present. A client built as `new Anthropic({ logLevel: "error" })` stays at `'error'` whatever the variable says. Remove the option or change it to the level you want.

**Debug logging is on, yet a body is missing.**
The `'debug'` level records HTTP requests and responses with their headers and most bodies. Three kinds of body are deliberately skipped:

- file uploads and downloads
- streamed responses, apart from an event that the SDK fails to parse
- error responses that the SDK goes on to retry

**Prompt text appears in the logs although the API key doesn't.**
Redaction covers some authentication-related headers, for example `authorization` and `x-api-key`. Sensitive data inside request and response bodies might remain visible at `'debug'`.

**A warning reached the console despite `logLevel: "off"` or a custom logger.**
Check whether it concerns a deprecation. Such warnings aren't bound by the level and can appear even at `'off'`. For a deprecated model or `thinking` setting, the SDK calls `console.warn`, custom logger or not.

**A script that matched log lines broke after an upgrade.**
Log messages exist only for debugging. Their format and their content may both change from one release to another.